# Reference: monthly limits on Claude usage bundles, individual plans versus Team

Claude usage bundles are prepaid, discounted packs of usage credits, the credits spent after a plan's included limits have been exceeded. Each plan that offers them limits how much can be bought at a discount in a month, and the limit differs between individual plans and Team plans.

| | Pro, Max, Ultra | Team |
| --- | --- | --- |
| Who purchases | The individual subscriber | Owners and Primary Owners |
| Discounted bundles per month | Up to $2000 worth | Up to $3000 worth |
| Usage beyond the limit | Billed at standard rates | Billed at standard rates |

**The limit is an amount of value.** It does not count purchases. You can buy several bundles in one month, as many as you like, until their combined value reaches $2000 on Pro, Max, or Ultra, or $3000 on Team.

**Pro, Max, and Ultra share one figure.** An Ultra subscriber has the same $2000 monthly limit as a Pro or Max subscriber. Team is the plan with the higher limit.

**Repeat purchases are allowed.** A Pro subscriber who bought a bundle early in the month and is running low can buy another in the same month if there is room under the $2000 limit. A Team Owner who has purchased $2000 worth of bundles still has $1000 of room before reaching $3000.

**Only the discount is limited.** On every one of these plans, usage that goes beyond the monthly limit is charged at standard rates.